**Our platform team put a shared LLM gateway between my service and Anthropic. I build the request myself, so surely my logs show what Claude receives?**

Not necessarily. A gateway, proxy or model router can rewrite the system prompt, the tools or the message history after your code has finished building the request. On models with preserved thinking, such as Claude Opus 5.5, the Claude API validates each `thinking` block's `signature` against the `system` prompt, `tools` and earlier messages that actually arrive, so an edit made inside the gateway can drop reasoning or fail the request while your own logs look clean. For preserved-thinking diagnosis, capture requests at the point where they leave the gateway on their way to the API.